After porting a genealogy research assistant from the Claude Agent SDK to Claude Managed Agents (beta, header `managed-agents-2026-04-01`), its developer notices several gaps. Nothing caps how long a search runs, typed shortcuts do nothing, the checks around tool calls never fire, and there is no outline-before-acting step.

These gaps are the expected tradeoff. Anthropic now runs the agent loop, so some things that the SDK handled automatically belong to the developer's client:

- **Plan mode:** run a planning-only session, then a second session that runs the plan.
- **Output styles and slash commands:** apply them before sending `user.message` or after receiving `agent.message`.
- **`PreToolUse` / `PostToolUse` hooks:** put the logic where the client handles `agent.custom_tool_use` events. For built-in tools, `permission_policy: always_ask` allows review of every call.
- **`max_turns`** (TypeScript: `maxTurns`): count turns in the client.

On Amazon Bedrock, parts of this migration don't apply as written.